A theater company's props-inventory agent will eventually call an internal search MCP server, but its developer wants a trial run with the sample server first. She needs to know where the addresses go.

In the Helm chart for MCP tunnels on Claude Platform (research preview), each upstream MCP server is an entry under `gateway.config.routes` in `values.yaml`, with or without programmatic access. For the sample server:

```yaml
gateway:
  config:
    routes:
      echo: http://hello-mcp:9000
```

For the real server the entry looks like `search: http://search-mcp.internal:8080`, and Claude reaches it at `search.<your-tunnel-domain>`.

One more key may apply when routes target in-cluster Services. Some managed Kubernetes distributions allocate the Service CIDR outside the standard private ranges. For such routes she adds `gateway.config.upstream.allowed_ips` in the same file, following the upstream IP validation rules.